**When speed is the constraint: lowering effort on four Claude models**

Lower values of `output_config.effort` in the Messages API give up some capability for faster, cheaper responses. Find your model below.

**Claude Sonnet 4.6.** Pick `low` for high-volume or latency-sensitive workloads, such as chat and non-coding use cases. If speed stops being the priority, `medium` is the recommended level, `high` handles complex reasoning where quality matters more than speed or cost, and `max` gives the highest capability with no constraints on token spending.

**Claude Sonnet 5.** Here too, `low` suits chat and non-coding traffic that is high in volume or sensitive to latency. If the goal is saving cost, `medium` is the step down from the default, and it is comparable to Claude Sonnet 4.6 at `high`.

**Claude Sonnet 5.5.** Besides lowering effort, you can have the model respond without thinking first. Send the thinking type `between_tools`, not `"disabled"`:

```python
client = anthropic.Anthropic()

response = client.messages.create(
    model="claude-sonnet-5-5",
    max_tokens=4096,
    thinking={"type": "between_tools"},
    output_config={"effort": "low"},
    messages=[{"role": "user", "content": "Suggest three titles for a talk on caching"}],
)
```

This Python request also works at `medium` or `high`. At `xhigh` or `max` it returns a 400 error, and adaptive thinking, the default, is required.

**Claude Opus 4.7.** Keep `low` for short, scoped tasks, and supply an explicit checklist when a task has multiple sections. `medium` gives good results at reduced cost for an average workflow, and `high` is often the best balance of quality and token efficiency for advanced use cases. Shallow reasoning on a complex problem calls for more effort. If latency forbids that, add guidance such as "This task involves multistep reasoning. Think carefully before responding."